Someone on Arch, Fedora, or any other distribution outside the Debian family should skip the Linux desktop package and use Claude Code through its command-line interface (CLI). For a person whose Linux environment is WSL 2 on a Windows PC, the app to install is the Windows desktop app, with sessions running in the WSL distribution. The beta Claude desktop app for Linux is meant for Debian-based systems such as Ubuntu 22.04 or later and Debian 12 or later.